A local newspaper is tagging decades of archived stories with an agent on Claude Managed Agents. The agent has a stronger model to lean on, and the editor asks two things: when does it ask for help, and where can she read what it was told?

Both answers come from how the advisor works in Managed Agents, where it is a beta feature. Once the agent's `multiagent` block contains `"advisor": {"type": "enabled", "model": ...}`, the session's primary thread can consult the named advisor model mid-turn, without waiting for the turn to finish. The guidance is then delivered as thread events on the session's event stream.

To build the editor's view, the developer reads that event stream. Code that searches a response for `advisor_tool_result` blocks finds nothing in a Managed Agents session, since those blocks are how the Messages API returns advice.